Each round of eval-guided iteration on a Claude API application is a paid run, so an eval too coarse to see the intended improvement wastes money round after round. To avoid discovering that late, verify the eval's sensitivity at two moments: once ahead of its first full pass, and once more ahead of round 1 of the iteration, known as a hillclimb. What gets verified at both points is the eval's resolution, its capacity to detect the effect behind the decision.